A finance partner supporting an engineering department hears that developers want Claude Code to approve routine actions by itself. He asks whether this will change the bill or slow anything down.

The developers mean auto mode, the Claude Code permissions mode Anthropic introduced on March 24, 2026, in which Claude makes permission decisions for the user and a classifier reviews each tool call before it runs. A tool call is an action Claude takes, such as writing a file or running a bash command. Anthropic says auto mode "may have a small impact on token consumption, cost, and latency for tool calls." The finance partner can therefore plan for a possible small effect in three places: the tokens used, the money spent, and the time each tool call takes. In return, developers get longer tasks with fewer interruptions.